Say a coworker published a Claude Code plugin that Anthropic's official catalog doesn't carry. Before it can be installed, Claude Code needs a one-time introduction to the catalog that lists it. From then on the plugin is browsable on the **Discover** tab of `/plugin`, and either `claude plugin install <plugin>@<marketplace>` (shell) or `/plugin install <plugin>@<marketplace>` (session) installs it, with the catalog's registered name after the `@`. Claude Code's term for such a plugin catalog is a marketplace.